**Staying healthy while the database switches over**

Kwame is on call for his company's Claude apps gateway, the private endpoint between Claude Code users and Amazon Bedrock. Its session state lives in Amazon RDS for PostgreSQL. While planning a failover drill, he wonders how to stop the gateway from failing its health check during the database's brief absence.

The answer sits in the `store` block of `gateway.yaml`. That block sets `postgres_url`, the connection string, and accepts an optional `readiness_grace_seconds`, which lets the gateway keep passing the health check through an RDS failover. Anthropic's AWS example ships the line commented out with a value of `300`. Kwame removes the `#`:

```yaml
store:
  postgres_url: ${GATEWAY_POSTGRES_URL}
  readiness_grace_seconds: 300
```

On EKS, `postgres_url` is written `${file:/secrets/postgres-url}` instead. The example is a starting point for customer-managed infrastructure and is not a supported production deployment.